To read the Activity Feed, an Admin API key must have been created after a particular switch was turned on. For that reason, Anthropic tells admins to start on the Compliance page in Claude Console and turn the feature on there, and only afterwards, on the Claude API, to create a fresh Admin API key. The feature in question is the Compliance API, which admins of eligible standalone Claude API and Claude Platform on AWS organizations can enable themselves.